Finding every place where access to a sensitive system is attached in Slack requires two checks. Attachments of a Claude Tag Bundle (a named set of access such as connectors and repositories) to channels and workspaces come back from the Claude Tag API, as entries of type `slack_channel` or `slack_workspace`. Attachments to anything else are left out of the response, so an administrator looks for them in claude.ai. The API's half of this work is the Bundle targets list, `client.beta.organization.claude_tag.bundles.targets.list` in the Python SDK, offered in beta to Claude Enterprise organizations only.